# Matching a tunnel install to its certificate authority

An MCP tunnel in Claude Enterprise can be installed on several clusters or hosts, and the tunnel's page lists its certificate authorities (CAs) under **Certificates**. To learn which listed CA belongs to a given install of the tunnel stack, you print that install's CA fingerprint. The fingerprint is the SHA-256 value of the CA certificate, written as 64 hexadecimal characters, and it identifies the matching entry on the page.

The match matters most when a CA is about to be revoked. Revocation takes effect at once: any install that still relies on the revoked CA starts failing requests immediately. The failures continue until an Owner adds the CA again or you replace it. For that reason, you print the fingerprint for each install before you ask an Owner, meaning someone with the Owner or Primary Owner role, to revoke anything.

There is one command for Helm, one for Docker Compose, and one for installs that use your own server certificate. They differ in how they read the certificate, and they share the same ending. Each one uses `openssl x509` with the options `-noout -fingerprint -sha256`, then passes the result through three filters:

```bash
cut -d= -f2 | tr -d : | tr A-F a-f
```

The `cut` step discards the label in front of the equals sign. The first `tr` deletes the colons between the digits, and the second turns the uppercase letters A to F into lowercase. What remains is one unbroken lowercase string, which you compare with the CAs under **Certificates**.